Automatic retries in the Anthropic Rust SDK (beta) apply to connection errors, timeouts, 408 Request Timeout, 409 Conflict, 429 Too Many Requests and 5xx server errors from the Claude API. The default limit is two retries, which makes three attempts in all. A narrower rule covers some create methods, among them `client.messages().batches().create()`: they are retried only following a 429 or a failure to connect, so that duplicate resources aren't created.